Twenty dollars on Claude Pro, $100 on Max 5x, and $200 on Max 20x: these are the amounts an individual subscriber can put toward Claude Agent SDK usage each billing cycle from June 15, 2026. A Max 5x user therefore has five times the Pro amount, and a Max 20x user has twice the Max 5x amount. The allowance carrying these values is the Agent SDK monthly credit, which eligible users must claim.